A developer building an internal dashboard has bare numbers for each member's spending cap and needs two labels for them: what stretch of time they cover and what money they are in.

Both are in every row of the `anthropic_beta_effective_spend_limits` data source, part of the Anthropic Terraform provider (public beta). `items.period` is the period that the row's effective limit and spend are reported for, and its available values are "daily", "monthly" and "weekly".

`items.currency` is the ISO 4217 code of the organization's billing currency. It is the unit for two attributes: `amount`, the effective limit, and `period_to_date_spend`, the member's spend so far. Both are expressed in that currency's minor unit, which is cents for USD. The dashboard can therefore take its labels from the row instead of assuming monthly dollars.